**Probe failed but there's no HTTP response to read**

*Validating an MCP OAuth vault credential through the Claude API's beta `mcp_oauth_validate` endpoint. `mcp_probe` is populated, but `mcp_probe.http_response` is `null`. Bug?*

That is expected behavior. `mcp_probe.http_response` holds the HTTP error response that the MCP server returned for the failing step, and it is `null` when the server returned none. A timeout, a DNS failure or a TLS failure are examples where nothing came back to capture. You can still read `mcp_probe.method` to see which MCP method failed, such as `initialize` or `tools/list`. Code that inspects the error should test `http_response` for `null` before reading fields like `status_code` or `body`.